Loops and routines, in Boris Cherny's description, slice a horizontal off the work of an engineering team. If there is one task every engineer does every day, such as code review, babysitting a pull request or addressing feedback, it can maybe be put in a loop or routine. Cherny, creator of Claude Code at Anthropic, said on the Ramp episode of Office Hours that his team has dozens of these, and that one of his is a routine that runs daily to delete dead code.